# Worked example: install instructions for a Claude Code plugin

An author has published the Claude Code plugin `deploy-helper` through their own marketplace, a catalog file in the GitHub repository `your-org/your-marketplace`. The plugin's README needs to tell users how to install and update it. All names here are placeholders.

The two-step route comes first. A user adds the marketplace once from the shell and then installs the plugin as `name@marketplace`:

```bash
claude plugin marketplace add your-org/your-marketplace
claude plugin install deploy-helper@your-marketplace
```

The argument to `marketplace add` is a GitHub `owner/repo` shorthand in this case. A URL or a path works there as well.

Next come the shortcuts, each listed with its minimum version. The `--marketplace` option adds the marketplace and installs the plugin together. Inside a session, on Claude Code v2.1.275 or later:

```text
/plugin install deploy-helper --marketplace your-org/your-marketplace
```

From the shell, on Claude Code v2.1.292 or later:

```bash
claude plugin install deploy-helper --marketplace your-org/your-marketplace
```

The README ends with the update command:

```bash
claude plugin update deploy-helper@your-marketplace
```

Run in the user's shell, it refreshes the marketplace and installs the new copy if the plugin's version has changed.

Before publishing these instructions, the author replaces `your-marketplace`. The part after `@` is the `name` at the top of `.claude-plugin/marketplace.json`, and a user can't have two marketplaces with the same name. The author therefore picks a name that other authors are unlikely to choose, sets it in the marketplace file, and uses it in the install and update commands.